A code-migration agent on Claude Opus 5.6 works through a repository with tool calls. Midway, a maintainer posts in the dashboard that one folder should be left alone. The app forwards the note right after the latest tool results, but the agent sometimes carries on as though nothing arrived.

The app is using a mid-conversation system message, a `role: "system"` entry appended to `messages[]` in the Claude API with no beta header. Claude Opus 5.6 might ignore such a message when it follows tool results, unless the message names its source. The remedy is to open the application's own text with a line that says where the note came from, such as "This app received the following while you were working."

```json
{"role": "system", "content": "This app received the following while you were working. Leave the legacy folder unchanged."}
```